Which earlier periods a profit and loss statement is compared with depends on one choice in Anthropic's finance plugin. Two comparisons come with a single month (`monthly`: prior month and prior-year month) and with a quarter (`quarterly`: prior quarter and prior-year quarter). One comparison comes with a full year (`annual`: prior year) and with year-to-date (`ytd`: prior-year YTD). These four values are the options for `period-type`, the first argument of the `/financial-statements` command.

```
/financial-statements monthly 2024-12
```